**Q: Am I right that I can call the zoom-meeting-sdk-web skill in the Zoom plugin directly, the way I'd run a slash command?**

No. The `zoom-meeting-sdk-web` skill, part of the partner-built Zoom plugin in anthropics/knowledge-work-plugins, is marked `user-invocable: false` in its front matter. What it declares instead is a list of trigger phrases related to embedding Zoom meetings on the web:

```yaml
user-invocable: false
triggers:
  - "embed meeting web"
  - "meeting in react"
  - "meeting in nextjs"
  - "meeting in vue"
  - "meeting in angular"
  - "component view"
  - "client view"
  - "web meeting sdk"
  - "javascript meeting"
  - "sharedarraybuffer"
```

Four of these phrases name frameworks (React, Next.js, Vue and Angular), two name the integration options of the Zoom Meeting SDK for Web, and one names SharedArrayBuffer.